Two cases remain after the listed fields of an Anthropic Compliance API Security posture activity have been mapped to Open Cybersecurity Schema Framework (OCSF) 1.6.0. In the first, a field is missing or set to `null`; a `null` `review_date`, for instance, means that `entity.data.review_date` is simply left off the event. In the second, a field is present but OCSF offers no attribute for it, or your handler does not know it. Keep such a field, under the name it has in the Activity Feed, inside the `unmapped` object.